**Q: I added a file in a new directory and Claude Approvals now says "No rule applies to" with my file's name in quotes. Should I just keep rerunning it?**

Hold off on the rerun until the policy covers the file. This title, like the general form **No rule applies to a changed file**, keeps the **Claude Approvals** check from passing, and the remedy is in the policy file. Ask whoever maintains that file for a rule with no `if` that covers your file. Once that rule merges, rerun the check.

The policy file is `.claude/approvals.yml`, and you can find its maintainer by seeing who last changed it on the default branch.